**I'm fairly new to this and building a customer-facing agent that calls several tools. A colleague mentioned Sonnet 5.5. Is that a fit, and how is it billed?**

It matches what Anthropic lists for the model. Claude Sonnet 5.5 is described as a high-performance model for coding and agents, suited to customer-facing agents and multi-tool workflows at scale, as well as everyday coding and developer loops.

Billing on the Claude Platform is per million tokens (MTok). Input runs $2 / MTok and output $10 / MTok. Prompt caching has separate rates for Sonnet 5.5: $0.10 / MTok to read from the cache and $2.50 / MTok to write to it, assuming the 5-minute TTL (time to live).